**Seven fields with no value in AWS analytics rows**

A developer checking rows from Claude Platform on AWS may notice that certain breakdown fields never hold a value, whatever range is queried. Seven dimensions are always `null` there in the beta Usage and Cost Analytics API. Four describe Claude Managed Agents: `agent_id`, `environment_id`, `deployment_id`, and `session_id`. The remaining three are `claude_tag_category`, `claude_tag_user_id`, and `user_profile_id`. A report on that platform therefore can't separate usage or cost by any of them.